**Our scripts finish in seconds. With Claude's code execution tool, do we just pay for those seconds?**

Not quite, because execution time has a 5-minute minimum. When a Claude API request uses the code execution tool without `web_search_20260209` (or later) or `web_fetch_20260209` (or later), it is billed by execution time, which is tracked separately from token usage.

Each organization receives 1,550 free hours per month. Usage past that allowance costs $0.05 USD per hour, per container. An organization that logs 2,000 container hours in a month pays for 450 of them, or $22.50. Note that including files in a request causes execution time to be billed even if the tool isn't called. With a qualifying web search or web fetch tool in the request, only standard token costs apply to code execution calls.